**Q: My understanding is that `model-update` in anthropics/financial-services only handles new earnings numbers. Right?**

No, earnings are one of three kinds of input it names. The `model-update` slash command, part of the equity-research plugin in Anthropic's anthropics/financial-services repository, tells Claude to load a skill that is also called `model-update` and then feed new information into a financial model. The instruction in the command file reads:

```
Load the `model-update` skill and plug in new earnings, guidance, or revised assumptions.
```

New guidance or a revised assumption is therefore as valid a reason to run the command as fresh earnings. The repository's README notes that its agents draft analyst work product, models included, for review by a qualified professional, and that you are responsible for verifying outputs.